Code that serves Claude's memory files on the Claude API has to handle two kinds of read: showing what a directory holds and returning what a file says. A request with `"path": "/memories"` wants the directory listing, whereas `"path": "/memories/customer_service_guidelines.xml"` wants the text of that file. Claude 4 and later models use a single memory tool command in both cases, so both requests reach the application with `"command": "view"`.